**Egress gateway and Git timings after a pause**

The egress gateway of a self-hosted Claude Managed Agents server keeps serving a paused agent's sandbox for a short while. It can send credentials for 1 minute and hold connections for 2 minutes. Git transfers that pass through the server wind down faster, ending within about 10 seconds. None of these delays has to be waited out, because stopping the sandbox ends the traffic sooner.